`ServerToolUseBlock` and `AdvisorToolResultBlock` are content block types added in version 0.1.65 of the Claude Agent SDK for Python. They surfaced server-executed tool calls, for example `advisor` and `web_search`, along with their results. Earlier releases silently dropped that content.

```python
def is_server_tool_block(block) -> bool:
    return isinstance(block, (ServerToolUseBlock, AdvisorToolResultBlock))
```